**Reaching Claude models through an AWS account from the CLI or an IDE**

A developer whose AWS account has Amazon Bedrock access can point the Claude Code CLI or an IDE extension at that service. One route is guided: a login wizard asks questions and stores the answers. The other route skips the wizard and relies on environment variables that you set yourself. Either one results in Claude Code on Amazon Bedrock. These two routes cover the CLI and IDE extensions, while the Claude Desktop app's **Code** tab needs configuration of the app itself.